A marketing analyst wrote a script that downloads the first file from a finished analysis run. She opened it expecting charts and found her own spreadsheet data.

Her script uses Claude Managed Agents, Anthropic's hosted runtime for stateful, tool-using agents, and follows the Claude Cookbook data analyst example published April 8, 2026. In that example, the Python call that lists a session's files returns the mounted input as well as the agent's outputs: the printed list shows both `report.html` and `sales_data.csv`. Code therefore has to choose by `filename`:

```python
outputs = client.beta.files.list(scope_id=session.id, betas=["managed-agents-2026-04-01"])
report = next((f for f in outputs.data if f.filename == "report.html"), None)
```

`scope_id` limits the list to one session, which is a running agent instance. The Files API is a separate beta feature, so using `scope_id` also requires the Managed Agents beta header `managed-agents-2026-04-01`.